# What are you auditing? Questions and answers

Four Claude Cookbook recipes involve reviewing or auditing, and each examines a different object.

**Which recipe examines what my agents did?**
"Review your agents' sessions for security issues with Claude" (October 2026) looks at finished sessions. Code first builds transcripts and flags suspicious items. Claude then reviews each session in a Claude Managed Agents dynamic workflow, and you receive a ranked report with quoted evidence.

**Must the reviewed agents run on Managed Agents?**
No. Messages API logs and Claude Agent SDK logs are accepted inputs alongside Managed Agents sessions.

**Which recipe reviews a code repository repeatedly?**
"Build a scheduled repository reviewer" (August 2026) does this with the Agent SDK. The agent is read-only, runs on a schedule and resumes its session. Its verdicts are schema-validated and tie each review to the last one.

**How do I audit my organization's API keys?**
Use the Admin API. An August 2026 recipe reaches it through `client.beta.organization`, a beta namespace in the Anthropic Python SDK. The same namespace is used to invite users, create workspaces, provision service accounts and read rate limits.

**What if the object is content that has to meet a written policy?**
"Content policy enforcement with Claude" (August 2026) turns the policy into deterministic JSON rules and pulls typed fields out of both text and images. A rule engine then produces auditable verdicts.

**Does a model make the judgment in all of these?**
It does not. Claude performs the review in the session security system, whereas the content policy rule engine never calls a model.